**Q: If Claude writes files early in a Claude Managed Agents session, are they still there for my next message? And does that mean data is being stored?**

Yes on both counts. Sessions in Claude Managed Agents (beta) are stateful, so the filesystem and the conversation history persist across multiple interactions. Transcripts stay until you delete them, and you can delete sessions through the API at any time. The consequence is that Managed Agents is not eligible for Zero Data Retention (ZDR). One exception exists: self-hosted Managed Agents, where the whole service runs on your own infrastructure, under Legacy ZDR.